Setup of the MCP connector in self-hosted Claude Managed Agents depends on two earlier steps. The connector attaches a Model Context Protocol (MCP) server's URL to an agent, and that agent can be saved only after the host is allowed. Begin by putting the exact hostname in `mcp.allowed_hostnames` in the settings file, including the port when other services share the host. Apply that change, and then add the URL. If the host isn't allowed yet, the save returns a `400` error: `MCP server URL host "{host}" is not allowed`.